A ski-resort concierge bot answers lift-hours questions cheaply but should reason harder when a guest asks for a week-long itinerary. Three pull requests each touch `effort`, the Claude API setting for how hard the model works, and the reviewer wants to know which ones hurt the prompt cache.

The first writes the model's default effort out explicitly. That equals omitting it, so the cache is unaffected.

The second changes top-level `effort` between requests in one conversation. Treat that as starting the cache over.

The third uses a per-message effort change for the itinerary turn. It keeps the cache only where both the model and the `thinking` setting that the code sends accept it; anywhere else the request returns a 400. Before merging it, check the app's model and `thinking` combination against Anthropic's per-message effort page.